**A user's tour of the message box in Claude Desktop v20.12914.0**

If your organization runs a third-party (3P) deployment of Claude Desktop, the release of 2026-12-31 changed several things you do from the message box.

Start with the + menu. A task's permission mode, which used to sit in a row under the box, moved into that menu under Permission mode. An icon beside + showed any mode but Auto. This held where the organization allowed Auto or Skip all approvals. In chats and tasks on your computer, the menu also gained files and ready-made prompts from your organization's connectors, for connectors that offer them.

Typing @ gained a new use if your administrator set `mcpFileMentionsEnabled` to `true`, which was off by default. In a chat or task on your computer, you could reference a file from Google Drive or Box, provided `managedMcpServers` had that service. Whatever you typed after @ went to the service before you sent the message.

Reminders came to tasks on your computer, where scheduled tasks were allowed. You asked Claude to remind you or to check back later, and it went on in the same task at that time. It did so later if it was still working or waiting for an answer there, or if Claude Desktop was closed.

Asking for a Slack draft also changed. In chats and tasks on your computer, outside Auto mode, Claude saved the draft in your own Slack without asking, while sending still asked. Administrators could restore the prompt by setting `slack_send_message_draft` to `ask` in `toolPolicy`.